Part 1 of the ramp walkthrough, the student onboarding skill in Anthropic's legal-clinic plugin (anthropics/claude-for-legal), is titled "This clinic" and covers five topics. Practice areas include what the clinic handles, what it doesn't, and where to refer out-of-scope issues. Clients means who they are, what they face and their languages. Jurisdiction covers courts, judges and local quirks. Case management covers tracking, where files live and what a well-documented case looks like. Supervision explains specifically what review happens before anything goes to a client or a court.